Chat is the name of the Claude interface that lives at claude.ai. A person who wants to use Anthropic's Claude through Chat goes to that address. Chat is one of five interfaces for accessing Claude; the other four are Claude for iOS, Claude for Android, Claude Desktop, and the Claude Console / API.